A dedicated federation rule for each Azure managed identity keeps revocation narrow in Workload Identity Federation. A federation rule states which Microsoft Entra tokens Anthropic will exchange for a Claude API access token. When each rule matches one identity, access for a single workload can be revoked while the other workloads continue unaffected. This is the reason to create one rule for every identity rather than a shared rule that authorizes several of them.